**Questions a Team Lead Might Ask About claude-tag-oncall**

*What is it?* It is a plugin in the anthropics/claude-tag-plugins repository that gives @Claude Tag oncall skills in Slack, including rotation handoff.

*Does the team have to run setup first?* No. The plugin works standalone, though it works better after setup. With nothing saved yet, it relies on what the channel shows and makes a single offer of setup.

*What does setup add?* The `oncall-init` skill saves the oncall memory, a single workspace file in which each team has its own section. Every skill checks for it first. From it, a skill can learn how channels are named, the rotation and services, which tools Claude can reach, the runbooks and dashboards, and the team's way of running incidents.

*Will knowledge stay locked in that memory?* The plugin provides a route out. Once a recorded fact has been confirmed three times, or has grown into a procedure, Claude proposes promoting it into the team's own runbook or policy doc. Acceptance rests with a person, and the memory retains a dated pointer.

*What does a handoff look like when nobody is watching?* A routine run always begins with a fixed run-summary block listing the window, counts, open items and needs-a-human. At least one chart is attached. The intent is that a person who reads only that message has the whole picture.

*Can such a run alter anything?* No. Nothing is changed on an unattended run. Actions such as acknowledging a page require connector access and confirmation from the person who asked.